When planning eval time for a preserved-thinking migration on the Claude API, schedule new runs for two of the three conditions. Those two use `drop_block`, which drops reasoning invalidated by history edits on models such as Claude Fable 5.2, once before the harness fixes and once after. The third condition is today's harness, whose existing eval score is simply reused, with the caveat that it is clean only when its runs got no 400s from the preserved-thinking check. That reused score is Arm 1, the baseline of the three-arm protocol.